A consultant helping a client evaluate Adspirer, a paid media plugin on the Claude marketplace, has already noted the tools named after ad platforms. He now wants the rest, so the client sees the full set before installing. The Adspirer listing includes ten more tools beyond the platform-named ones:

```
audit_conversion_tracking
get_campaign_performance
get_meta_campaign_performance
monitoring_and_reporting
get_connections_status
get_usage_status
get_tool_schema
search_tools
start_here
switch_primary_account
```

The listing gives these names without individual descriptions, so he records them exactly as written. Together with the eight platform-named tools (`google_ads`, `meta_ads`, `tiktok_ads`, `linkedin_ads`, `amazon_ads`, `chatgpt_ads`, `google_analytics` and `klaviyo`), they make up the eighteen tools Adspirer lists.